Seeing a price next to a model name, the developer of a campground-booking site concludes that Claude Sonnet 4.5 is still a normal choice for rewriting site descriptions in bulk. A listed price does not settle availability. Claude Sonnet 4.5 and Claude Sonnet 4 both appear in the Message Batches API price table at $1.50 / MTok input and $7.50 / MTok output, where MTok means one million tokens, yet both are marked retired.

The exceptions differ. Claude Sonnet 4.5 is retired except on Amazon Bedrock (bedrock-runtime). Claude Sonnet 4 is retired except on Claude Models on Google Cloud (Google managed).

All active models support the Message Batches API, so on the Claude API the developer picks one of those. Claude Sonnet 4.6 has the same $1.50 and $7.50 batch rates, and Claude Sonnet 5.6 costs $1 input and $5 output per MTok.